How does an agent know when to wrap up? A developer whose address-deduplication agent works through a customer list on Claude Haiku 4.5 wants it to finish cleanly before space runs out.

Context awareness covers this, and only Claude Sonnet 4.5 and Claude Haiku 4.5 have it. The Claude API injects two tags. The first, in the system prompt of every request, states the total context window:

```xml
<budget:token_budget>200000</budget:token_budget>
```

The second follows each tool call and reports remaining capacity:

```xml
<system_warning>Token usage: 35000/200000; 165000 remaining</system_warning>
```

Nothing needs enabling, and the developer never sends these tags. No other model receives them; task budgets, in beta, give supported models an explicit budget. Claude Sonnet 4.5 is retired on Anthropic-operated platforms, while partner-operated platforms set their own retirement schedules.